Anthropic's "Zero Trust for AI agents" guide says the AI-driven speed-up in exploitation "matters twice" for any organization deploying agents. First, the infrastructure that the agents run on is exposed to AI-accelerated offense like the rest of the organization's estate. Second, the agents themselves introduce autonomy: they interpret goals, select tools, and execute multi-step operations.